January 8, 2027 is the retirement date on Amazon Bedrock, and September 14, 2026 was the retirement date on Vertex, for one of Anthropic's models. Claude Code began warning about this retirement in version 2.1.353 and points users to `/model`, the command for switching models. The model that these dates and warnings concern is Claude Opus 4.1.